What an application can do to its own process, credentials or telemetry is not a review finding for the Anthropic SDK for Rust. Neither is absent client-side validation, an API response left unchecked at runtime, or a skipped runtime type check on input that the caller's types already cover, and proposing such checks on grounds of idiom or robustness is ruled out. A gap may still be raised for values deciding security or permission questions, and for reads into a possibly non-object error body that would otherwise throw, with the fields passing through as-is. This guidance is in REVIEW.md in anthropic-sdk-rust.